**Audit checklist: Anthropic federation rules that trust Google Cloud**

Use this list during a periodic review of Workload Identity Federation (WIF), the mechanism through which Cloud Run, Cloud Functions, App Engine, Compute Engine and GKE workloads exchange Google-signed identity tokens for Claude API access tokens. One issuer, `https://accounts.google.com`, covers all of those surfaces, and the federation rules tell workloads apart. Each rule's `match` block should be as narrow as the use case allows.

**1. Does any rule contain a wildcard `subject_prefix`?**
Treat this as the most urgent finding. With Google tokens, a `subject_prefix` ending in `*` matches arbitrary service accounts in every Google Cloud project, not just yours, and any of them could obtain a federated Anthropic token. Replace it with an exact `claims.sub`.

**2. Are the narrowing controls all present?**

| Control | Where it applies | Expected state |
|---|---|---|
| `claims.sub` | Every Google rule | Full numeric unique ID |
| `claims.email` | Every Google rule | Service account address, alongside `sub` |
| `audience` | Every Google rule | Exact value requested from the metadata server |
| Project `condition` | GKE | Pinned to one project |

**3. For GKE, is the project pinned?**
When the workload requests `format=full` tokens, the rule can carry a `condition` that limits it to nodes of a single project:

```text
claims.google.compute_engine.project_id == "my-project"
```

Confirm that the project ID in the expression is the one hosting the cluster.

**4. Does a single rule serve several environments?**
Production and staging should each have a federation rule of their own. With separate rules, revoking staging's access leaves production working, and the reverse also holds. Flag any shared rule for splitting.